The onboarding checklist at a bicycle repair marketplace has a line that reads "pick a capacity level for Claude." A new hire, who is building a feature that suggests likely faults from a rider's description, cannot work out how to complete that item.

The line can be deleted. The Claude API organizes its limits into usage tiers, and an organization is placed on a tier automatically, so the starting tier is not something the developer selects. The tier determines the spend limits (maximum monthly cost) and the rate limits (requests and tokens per minute).

A better checklist item is "look up our limits." The Claude Console lists rate limits at `https://platform.claude.com/spending/rate-limits` and spend limits at `https://platform.claude.com/spending/spend-limits`. The first placement is a starting point, and the organization can move to a higher tier over time.